A 500 ms pause opens the routine for catching up on video after a mid-session join in the Zoom Video SDK for Web; it gives the participant list time to populate. The app then walks through `client.getAllUser()`, passes over its own `userId`, and calls `stream.attachVideo()` for everyone whose `bVideoOn` flag is true. In the Zoom plugin's video-rendering guide, this routine is `renderExistingParticipants()`, invoked once the user has joined and started their own video.

```javascript
// Call after joining and starting your own video
await startOwnVideo();
await renderExistingParticipants();
```